Some changes to what Claude can reach from Slack have to be made in claude.ai, because certain Claude Tag Bundles change only there. Code that manages Bundles through the Claude Tag API, a beta for Claude Enterprise organizations only, should allow for them. They are known as Bundles that the API can't change, and the Bundle that a Claude Tag on-call setup attaches is among them.